**Q: The 45-day CCPA response window is well established. I'd guess the privacy-legal DSAR skill puts it in its lowest-priority checking tier but still wants it checked. True?**

True on both counts. The dsar-response skill in Anthropic's claude-for-legal repository gives the 45-day CCPA response window under § 1798.130(a)(2), as a concept, as one of its examples of a `[settled]` citation. That tag is one of three tiers for model-knowledge citations, alongside `[verify]` and `[verify-pinpoint]`, and it marks stable, well-known statutory and regulatory references that are unlikely to have changed.

Being `[settled]` lowers the priority of checking without removing it. The skill's wording for this tier is "Still verify before filing, but lower priority." Other examples in the same tier are GDPR Art. 33, CCPA § 1798.100 and FTC Act § 5.